Managing the phone numbers of a whole Zoom account involves creating, activating, assigning, updating and deleting them. Related tasks include adding BYOC phone numbers, attaching a number to an SMS campaign, and calling "Add peering phone numbers", "Update peering phone numbers" or "Remove peering phone numbers". According to the classic scopes reference in the Zoom plugin for Claude, part of the anthropics/knowledge-work-plugins repository, the classic OAuth scope associated with these APIs is `phone:write:admin`.